While reviewing a recipe-extraction service, Tomasz asks whether the hand-written JSON schema in the repository reaches the API exactly as written or gets adjusted on the way. He needs to know before he compares the file with outgoing requests.

In the Anthropic TypeScript SDK, `jsonSchemaOutputFormat(schema, options?)` builds a JSON schema output format from a raw JSON schema. Its option `transform?: boolean` decides whether the schema is transformed for Claude compatibility, and the default is `true`. A call with no options therefore transforms the schema. To switch that step off, Tomasz passes `false`:

```ts
import { jsonSchemaOutputFormat } from '@anthropic-ai/sdk/helpers/json-schema';

const transformed = jsonSchemaOutputFormat(schema);
const untransformed = jsonSchemaOutputFormat(schema, { transform: false });
```

Either value goes into `output_config.format` of a `client.messages.parse()` call.